A school's yearbook tool wakes up once a year to suggest captions for club photos. This time, each call to `claude-sonnet-4-20250514` on the Claude API comes back with a 404 `not_found_error`. The teacher who maintains it wraps the call in a retry loop, and every attempt fails the same way.

Retries can't bring the model back, because Claude Sonnet 4 is retired, meaning that it is no longer available for use. Anthropic deprecated it on April 14, 2026, in the same notice that covered Claude Opus 4, and retired it on the Claude API on June 15, 2026.

The fix is to change the model name to the recommended replacement, `claude-sonnet-5-5`. The shared notice didn't mean a shared successor: Claude Opus 4 (`claude-opus-4-20250514`) was pointed to `claude-opus-4-8`, while Claude Sonnet 4 was pointed to `claude-sonnet-5-5`.